**`prefix_binding_mismatch` when the requests look identical**

A `prefix_binding_mismatch` entry in `input_transformations` (returned by the Claude API with the beta header `thinking-binding-controls-2026-08-01`) reports that the content before a thinking block isn't what the block recorded. It applies to models with preserved thinking, such as `claude-opus-5-6`. Sometimes a comparison of `system`, `tools`, and `messages` turns up no difference. Three less visible causes are worth checking then:

- The content behind an image or document URL changed.
- An MCP server's tool list changed.
- A thinking block was left out, moved, or put back.